**A reply on my thread stopped partway and has a resumption token. Do I send "please continue" as a new user message?**

No new message is needed. On a message thread (beta) in the Anthropic TypeScript SDK, which stores the conversation server-side, calling `send()` with no messages resumes a reply that has a token. Two conditions apply: `resumption` must be enabled, and the `resumption-2026-10-08` beta must be in use.

```ts
const rest = await thread.send();
```

The exception concerns tool use. If it was `thread.toolRunner()`, the helper that runs the tool loop over the thread, that stopped at that point, call `thread.toolRunner()` again instead of `send()`.